A hotel's concierge bot on Claude Opus 4.8 books spa slots, restaurant tables and taxis through three small tools, then returns a JSON summary for the front desk. Each tool has seven fields that may be left out and the summary has four. The developer checked each definition separately and found none of them large.

Structured outputs on Claude 5.5 and earlier models counts across the whole request. The limit is 24 optional parameters, where optional means not listed in `required`, summed over every strict tool schema (`strict: true`) and every JSON output schema together. This bot has 21 plus 4, which is 25 and one over.

Modest tools get there quickly: four strict tools with six optional parameters each already reach 24. Moving fields into `required` where possible lowers the total.